**Questions and answers about Millennium's AI lab and its work with Anthropic**

*What does Millennium use its AI lab for?*
Millennium, an alternative investment management firm, uses its internal AI lab to pressure test Anthropic's latest Claude models against ambitious use cases. As of August 2026, the lab was also where a digital risk analyst was being built. That tool is an AI teammate for the firm's risk managers, co-developed with Anthropic.

*Who builds the digital risk analyst?*
As of August 2026 the builders were Millennium's risk experts. Anthropic's research and applied AI teams worked beside them in the lab.

*How is the analyst's work kept secure and auditable?*
Anthropic's August 6, 2026 article lists three measures. The analyst records a log of its reasoning, its actions are tried out in sandboxed environments, and its decisions must be evaluated and approved by human experts.

*Do other Millennium employees use Anthropic's tools?*
They do. Staff turn to Claude Code for writing software, building products and improving workflows, including across many of Millennium's 340+ investment teams.